**Tidying the history costs cache hits**

A travel-booking agent built on the Claude Messages API uses async tools for slow fare searches. Its developer omits some of Claude's responses from `messages` to keep the history neat, then sees occasional prompt cache misses when a fare result comes in.

A late result, meaning a tool result delivered after the conversation has moved past the call, normally goes at the end of `messages` and leaves the cache alone. Two situations differ:

* After an empty response, or a response that the app left out, a late result can invalidate the cache from the previous result onward.
* Right after a response that ends at a `compaction` block, a late result can invalidate the cache starting at that call's latest result before the block.

The travel app's omitted responses match the first case, so fare results sent after them can trigger the misses.